# Test plan for an attachment helper on self-hosted Claude Managed Agents

An attachment helper is the part of a client that adds images and documents to the messages sent to an agent session. Each image or document has a source type that says how its content arrives: `url` points to it, `base64` carries the encoded content, and `text` carries a document's text. These cases test a helper against a self-hosted Claude Managed Agents server.

**Case 1: image in a user message.** Expect a `base64` source. A `url` source loads only when the server calls the Claude API with no model gateway in between. In any other setup, the model receives the URL and not the picture.

**Case 2: document in a user message.** Accept either `base64` or `text`. The `text` option is for documents, so it can't replace `base64` in case 1.

**Case 3: server behind a model gateway.** Confirm that no `url` source is sent. While the gateway configuration is under test, also confirm that sessions are created without async tools. The same rule about async tools holds for Amazon Bedrock in AWS GovCloud.

**Case 4: tool result from a worker.** Assert that the result has no `url` source. The server answers a worker that returns an image or document by URL with a `400` error.

**Case 5: message from an untrusted sender that contains an image URL.** Expect the helper to check the URL before it forwards the message. The Claude API can load images and documents from any site, and a URL can carry data to the site that it names. Turning web tools off doesn't make this case pass, because the server's web and MCP settings don't cover these URLs.